Kenji runs sales operations at a staffing agency and has to prepare a new AI tool for the prospecting team. His questions are practical: what has to be set up first, and what does a finished workflow look like?

Anthropic's on-demand webinar "Claude for Business Development Representatives" takes up both. Its getting-started portion covers setting up Claude Cowork with the connectors and skills that business development workflows need. It also builds two workflows live. One drafts inbox replies automatically, in the rep's tone and format, ready for sign-off. The other is an overnight account sweep that runs across every account and pulls hiring intent, funding news and other warm signals, so reps know where to focus when the day begins. The business development team at Anthropic runs these Claude Cowork workflows every week.